**Q: I have a draft spec change for MCP audit logging in large companies. Can I get the Enterprise Interest Group to author and sponsor the SEP?**

No. The Model Context Protocol (MCP) Enterprise Interest Group, usually called the Enterprise IG, neither writes nor owns SEPs, the proposals for changes to the specification. What it produces is problem statements, use cases and recommendations. Concrete specification changes are driven through the appropriate Working Groups. If your draft grew out of a gap you hit in a production deployment, describe that gap as a problem statement or use case for the Enterprise IG. The group can turn it into a recommendation for the relevant Working Group, and the specification work happens there.